# How to revise an existing deck with Claude for PowerPoint

Claude for PowerPoint (Pro, Max, Team, and Enterprise plans) can edit particular slides without regenerating the whole presentation. This procedure takes a finished draft through a round of feedback.

1. **Name the target of each change.** Claude can act on an individual slide or a single element, so say exactly what should change and where. "Simplify the text on slide 3, it's too dense" gives both the location and the problem.

2. **Tighten the content.** Merge overlapping material with a prompt such as "Combine slides 5 and 6 into a single summary." If a part of the deck is too text-heavy, try "Make the recommendations section more visual."

3. **Fix the sequence.** Claude can reorder slides as well as rewrite them. To put the conclusion up front, ask it to "Reorder slides to lead with recommendations first."

4. **Add signposts.** "Add transition slides between each major section" marks the breaks in a long deck.

5. **Build the agenda once the order is settled.** The prompt "Create an agenda slide that reflects the current structure" draws on the deck as it stands, so it fits well after steps 3 and 4.

6. **Review before finalizing.** Always look over what Claude changed before treating the work as done. Confirm as well that the output matches your organization's brand guidelines. Claude aims to maintain template compliance without introducing off-brand elements, and verifying the result remains your task.